**Allow images and PDFs by URL (Claude Console setting)**

**Allow images and PDFs by URL** is a setting on the **Capabilities** page of the Claude Console that governs images and PDFs supplied with a `url` source. It is on by default, and an organization admin can turn it off. A change can take up to an hour to apply. The setting is available only on the Claude API, Claude Platform on AWS, and Claude Models on Google Cloud (Anthropic managed). Web search, web fetch, and the MCP connector have separate settings on the same page.